**Our old agent loop sent "keep going" after every turn. Should I do the same while a Managed Agents outcome is running?**

Drop those prompts. Once you send `user.define_outcome` in Claude Managed Agents (beta), the harness runs an iterate, grade and revise loop, and the agent already knows to keep working until the outcome reaches a terminal result.

Steering remains allowed and is optional. If you want to nudge direction mid-outcome, send a `user.message` event with actual guidance, such as which part of a report to emphasize. State matters, though: a session waiting on you (`stop_reason: requires_action`) or paused at its budget (`budget_reached`) accepts only settle events and returns a 400 for a steering message. With async tools, the message is usually accepted at `requires_action`.